**I've got a P-384 key in Azure Key Vault and want DNS auth for the MCP Registry. How do I get the public key out for the TXT record? Do I have to export it myself?**

No export is needed. The `mcp-publisher` CLI shows it to you when you attempt a login:

```bash
mcp-publisher login dns azure-key-vault --domain="${MY_DOMAIN}" --vault "${MY_KEY_VAULT}" --key "${MY_KEY_NAME}"
```

That first attempt displays an "Expected proof record" in this shape:

```text
${MY_DOMAIN}. IN TXT "v=MCPv1; k=ecdsap384; p=${PUBLIC_KEY}"
```

Copy the record into your DNS provider's control panel at the apex of the domain (`example.com`, not a selector such as `_mcp-auth.example.com`). Once it has propagated, which can take several minutes, run exactly the same command a second time to log in. The official MCP Registry is still in preview.